**`requiredMinimumVersion`, `cleanupPeriodDays` and `companyAnnouncements`**

These three top-level keys can appear in Claude Code managed settings, which administrators deploy as `managed-settings.json`. `requiredMinimumVersion` sets a minimum Claude Code version, and the example value refuses to start on versions older than 2.1.285. `cleanupPeriodDays` set to `7` deletes session transcripts and some other local data after 7 days. `companyAnnouncements` is an array of strings that shows a message to every user at startup.

```json
{
  "requiredMinimumVersion": "2.1.285",
  "cleanupPeriodDays": 7,
  "companyAnnouncements": [
    "Welcome to Acme Corp! Review our code guidelines at docs.example.com"
  ]
}
```